**Giving a Claude Code session custom variables and secrets in GitHub Actions**

A deployment task run by Claude Code may need values like a staging environment name or a database URL stored as a GitHub secret. With the Claude Code Base Action (`anthropics/claude-code-base-action@beta`), such variables reach the session when they are placed in the JSON given to the `settings` input, under the `env` key. Secret references like `"${{ secrets.STAGING_DB_URL }}"` are allowed as values there.

```yaml
settings: |
  {
    "env": {
      "ENVIRONMENT": "staging",
      "DATABASE_URL": "${{ secrets.STAGING_DB_URL }}"
    }
  }
```